**`client.beta.vaults`: create, retrieve, update, list**

`client.beta.vaults` is the beta vault resource of the Anthropic Python SDK. Its `create(**params)` method calls POST /v1/vaults, `retrieve(vault_id)` calls GET /v1/vaults/{vault_id}, and `update(vault_id, **params)` calls POST /v1/vaults/{vault_id}. All three return a `BetaManagedAgentsVault`. The `list(**params)` method calls GET /v1/vaults and returns `SyncPageCursor[BetaManagedAgentsVault]`. Here `client` is an SDK client and `params` holds keyword arguments.

```python
vault = client.beta.vaults.create(**params)
vault = client.beta.vaults.retrieve(vault_id)
vault = client.beta.vaults.update(vault_id, **params)
vaults = client.beta.vaults.list(**params)
```